An internal coding helper at a furniture retailer stops partway through a task, waiting for permission to use a tool. The Rust developer wonders who is supposed to answer, since no person can sit beside every run.

With Claude Managed Agents (beta), a tool call can pause for approval under the `auto` permission policy. The application's own approval function supplies the answer, and it may do so in two ways: by asking a person, or by applying a rule the developer wrote. In the Rust SDK the function takes the tool's name and its input as a `serde_json::Value`. A rule might look like this, with a made-up custom tool name:

```rust
fn approve(name: &str, _input: &serde_json::Value) -> bool {
    name == "lookup_sku"
}
```

The event loop turns the result into `Allow` or `Deny` on `BetaManagedAgentsUserToolConfirmationResult`. The rule should never allow every paused call, and when nobody is watching the run, the function should deny.